**Filling in the header fields of an automation step**

Kwame works in revenue operations and uses a workflow tool with a generic HTTP step. He wants it to read the details of the access set that Claude uses in the sales Slack channel. The form has blank header rows, and he is unsure what to type.

The set is a Claude Tag Bundle, a named set of access for a Slack channel or workspace, and Get Bundle (`GET /v1/organizations/claude_tag/bundles/{bundle_id}`) in the Claude API's beta organization API fetches it. The endpoint accepts two optional headers: `anthropic-version`, a string, and `anthropic-beta`, an array of AnthropicBeta values. Anthropic's example request sends both, along with the API key:

```
anthropic-version: 2026-10-21
anthropic-beta: experimental-claude-tag-2026-10-21
Authorization: Bearer $ANTHROPIC_API_KEY
```

Kwame copies those rows into the form and puts his API key after `Bearer`.